**Q: The Binder Gauntlet fetch script gave me `5C3T.cif` and `5X8L.cif`. What are those two for, and do I need both?**

Both files land in `target/` and give different views of PD-L1, the sample target in Anthropic's life-sciences repository. PDB 5C3T is the PD-1-binding (IgV) domain of human PD-L1 on its own, so the sample uses it as an unbound view of the design construct, which is that same domain. PDB 5X8L is PD-L1 in complex with the Fab of an approved anti-PD-L1 antibody, and it shows which part of the face a therapeutic antibody covers. The sample README marks 5X8L as optional; 5C3T carries no such label.